Yuki keeps an archive of helper-agent results going back many releases and replays them through a reporting tool. Old records lack fields that new ones have, and a switch over three fixed tier names no longer matches the current typings.

Both symptoms trace to a change in `AgentOutput`, the result type of the TypeScript Agent SDK's `Agent` tool. Before v2.1.207, the published type was narrower. It omitted `worktreePath`, `worktreeBranch`, `citations`, `toolStats.frameCount`, and the `inference_geo`, `speed` and `iterations` usage fields. It also typed `service_tier` as `"standard" | "priority" | "batch"`, whereas the type now says `string | null`. Any field marked optional can be absent on results recorded by earlier versions, so Yuki adds defaults:

```typescript
import type { AgentOutput } from "@anthropic-ai/claude-agent-sdk/sdk-tools";

function row(out: AgentOutput) {
  if (out.status !== "completed") return;
  return {
    tier: out.usage.service_tier ?? "unknown",
    speed: out.usage.speed ?? "unknown",
    frames: out.toolStats?.frameCount ?? 0,
  };
}
```